**Q: My understanding is that `/goal` in Claude Code fires on a timer and keeps going until it succeeds, however long that takes. Correct?**

No, on both counts. The Claude Code team describes `/goal` as the command for a goal-based loop, which is triggered by a manual prompt that you give in real time. It has two ways to stop: the goal is achieved, or a maximum number of turns is reached. The team's June 2026 loops article says goal-based loops are best for tasks that have verifiable exit criteria. To manage usage, the team suggests setting specific completion criteria and an explicit turn cap, such as "stop after 5 tries." Triggering on an interval belongs to time-based loops, which use `/loop` and `/schedule`.